**Q: I assumed the Executive Summary in a cim-builder CIM is purely narrative, with numbers and deal terms saved for later sections. Is that how it works?**

No. In the structure set by the cim-builder skill from Anthropic's Investment Banking plugin, the Executive Summary of a Confidential Information Memorandum (CIM) runs 2-3 pages and already includes financial and transaction content. It has four parts. The company overview explains what the company does and why it wins. The investment highlights give 5-7 key selling points. A financial summary reports headline revenue, EBITDA (earnings before interest, taxes, depreciation and amortization), growth and margins. Finally, a transaction overview states what is being sold and the indicative timeline.